Two amusement parks, each with its own Claude organization and chat guide, are being brought under one parent organization next month. The developer who maintains the script that fetches Anthropic's review cases for the first park wants to know what will break and whether the script will then see both parks.

The script uses the Safety Cases API (beta, part of the Compliance API) with a Console Admin API key on Claude Platform. The move affects it in two ways.

First, keys created before the organization joined the parent lose access, and their requests return 403. The fix is to create another Console Admin API key after the move and put it in the script.

Second, the reach does not widen. A key sees only its own organization's Safety Cases, even under a parent organization. Covering the second park takes a key from that park's organization.